**Sending and receiving screen shares with the Zoom Video SDK for Web**

Sharing your own screen and viewing someone else's are separate tasks in the Zoom Video SDK for Web, according to the Zoom plugin's video-sdk/web skill. On the sending side, the app has to choose the right element type, which it learns from `isStartShareScreenWithVideoElement()`, and the share itself uses `startShareScreen()`. On the receiving side, the app listens for the `active-share-change` event and displays the share through `startShareView()`.